Claude Desktop's Code tab behaves in one of three ways when a Claude apps gateway policy holds `code` settings and a `desktop` key, Desktop is 2.9939.2 or later, but the session machine's managed settings don't name the gateway or it doesn't reach the gateway over HTTPS on a private network:

* Over HTTPS, with bundled Claude Code v2.1.296 or later, it doesn't start, and the reply to the user's prompt says why.
* Over HTTPS, with an earlier bundled version, it starts without the `code` settings, and nothing in the session says so.
* Over plain HTTP, it starts without the `code` settings, whichever version is bundled.